The `kind` of an `Attachment` determines how the claude-api skill's hillclimb eval report (state schema v2) displays that artifact:

| `kind` | Display |
|---|---|
| `image`, `svg` | inline |
| `html` | sandboxed scrollable iframe |
| `pdf` | browser's native viewer in a scrollable embed |
| `json`, `text`, `code` | a `<pre>` element |
| `file`, `url` | download/open chip |

The `file` kind covers docx, pptx and anything else. A Hide/Show toggle is present for every kind.